**How to import cookies into Claude's built-in browser**

*I skipped a prompt about staying signed in when Claude Desktop's browser first opened. Did I miss my chance, and will it grab my bank login?*

You can still import. The first-run prompt is **Stay signed in to your sites**, with an **Import cookies** choice. After skipping it, open the browser panel's **⋮** menu and select **Import cookies**. Next, choose the browser to import from, clear any site you don't want, and confirm.

Your bank deserves a look, because every site starts selected. Banking, email, and sign-in providers are labeled and listed first, so clear them before confirming if you want them left out. On Team and Enterprise plans, the option is hidden if an owner turned off cookie import.